**The Microsoft 365 connector in Claude Desktop on cloud providers**

A Microsoft 365 connector is available with Claude Desktop on AWS, Google Cloud, and Microsoft Foundry, and it can run entirely on the device. Anthropic mentioned the connector on June 22, 2026, in the changelog entry announcing that the full Claude Desktop app was in beta on those three providers. That app combines chat, Claude Cowork, and Claude Code for organizations that use Claude Desktop through one of them.